Intake routing in Anthropic's legal-clinic plugin depends on the clinic's profile: student-facing skills won't send intakes to a practice area until it appears under `## Clinic profile` in CLAUDE.md. A supervisor can add a missing area afterward by running `/legal-clinic:cold-start-interview --redo`. An unlisted area does not block authoring a guide for it, though; `/legal-clinic:build-guide` gives the supervisor this warning and writes the guide anyway.